**How to get started with the Lyrenth plugin for Claude**

Lyrenth is a Claude marketplace plugin that reads public web pages and returns them as clean Markdown documents. These steps cover a first session with it.

1. **Get an API key.** Lyrenth offers a free key at https://lyrenth.com/signup. Its listing says that signing up takes about a minute.

2. **Add the plugin.** The Lyrenth page in the Claude marketplace has an "Add to Claude" link. The plugin comes with three tools, named `read_url`, `read_urls` and `check_usage`.

3. **Read a page.** Use `read_url` on a public URL. The result is what Lyrenth calls an AIDocument, its name for the cleaned, token-efficient form of the page.

4. **Look at the provenance header.** Every read carries one. It shows how many tokens the result contains and how much smaller it is than the raw page, which makes the effect of the cleanup visible for that particular URL.

5. **Check the account.** The `check_usage` tool returns the plan tier, the credits used, the credits remaining and the reset date. Calling it before a long run of reads shows how many credits are left to work with.

The remaining tool, `read_urls`, is the batch counterpart of `read_url` and is meant for reading several pages in one call.